Public channels, company-wide lists, counterparty or opposing counsel, vendors and, for work product, clients all waive privilege protection, according to Anthropic's claude-for-legal commercial-legal plugin. For that reason, when a user says where an NDA triage result is going, Claude is instructed to ask first whether that recipient falls inside the privilege circle, before it produces anything. This step is the destination check of the `nda-review` skill, which points to `## Shared guardrails → Destination check` in the plugin's CLAUDE.md as the canonical version.